# Following one image through the Claude API: rejected, resized or untouched

An image sent to a Claude model has three possible fates. This passage groups the rules by outcome.

**It has to be a supported type.** The list has four entries: JPEG (`image/jpeg`), PNG (`image/png`), GIF (`image/gif`) and WebP (`image/webp`). An animated file contributes its first frame and nothing more.

**It has to fit the file size and dimension caps.** Measured after base64 encoding, an image may be 10 MB on the Claude API and on Claude Models on Google Cloud (Google managed), and 5 MB on Amazon Bedrock. Its dimensions may reach 8000x8000 px, as long as the request holds 20 images or fewer. Past 20, a tighter dimension limit covers every image in the request. An image that breaks it draws an `invalid_request_error` whose message refers to "many-image requests" and reports the current limit in pixels.

**It may be shrunk to the model's native resolution.** This third limit differs from the other two because exceeding it is normally not an error. Each model has a long-edge limit and a limit on visual tokens, the 28×28-pixel patches that an image is divided into. An image over either one is scaled to the biggest size that fits, with its aspect ratio preserved, and this puts a ceiling on token cost.

Two cases replace that downscaling with rejection:

- The developer sets the image block's `transformations` field to ask for an error on oversized input.
- The image is a screenshot or zoom image returned to the computer use or browser use toolset, which the API never shrinks.

**Otherwise it passes through unchanged.** A 1000x1000 px PNG well under the size cap is processed at full size.